Secret masking got better in version 0.3.326 of the Claude Agent SDK for TypeScript, but in one field only. An app that shows a pending tool call to a person benefits when it displays the call's `description`, where the improvement landed. The `input` of the same call was not altered by that release. Both values are passed to the app's permission callback, which is named `canUseTool`.